A developer building a company chatbot on Claude wants the bot to sound like the same assistant in every exchange. For role-based applications of this kind, that steadiness has to be prompted for on purpose. Part of the work goes into a system prompt that establishes the role and personality. The other part is a list of likely scenarios with the replies expected in each. Together, these two techniques are the recommended way to keep Claude in character.